**Q: After a user logs in, my Claude Opus 5.5 chatbot unlocks an order-lookup tool. Cache reads fall to nothing on that turn. Why, and what's the fix?**

Tool definitions render first in a Claude API prompt, ahead of `system` and `messages`. Appending your order-lookup tool to the top-level `tools` array changes the very start of the prefix, which invalidates the tools, system and messages caches together.

Leave the top-level definitions as they were. Introduce the new tool with a `tool_addition` block, and retire a tool with a `tool_removal` block. These travel in a system message inside `messages[]`, after the cached prefix, so the earlier bytes still match.

The feature is in beta. Send one of two headers, `mid-conversation-tool-changes-2026-07-01` or `inline-tools-2026-09-15`. Claude Opus 5.5 supports it, but not every model does: Claude Sonnet 5 is excluded.